Hana is preparing a new collector that won't be ready until next week, yet she wants it registered with the Claude API today, without spans arriving in the meantime.

The setting she needs is in the optional `traces` object of a telemetry destination, the OpenTelemetry endpoint created with `POST /v1/organizations/telemetry_destinations`. That object holds four settings: `content_mode`, `enabled`, `endpoint_url` and `max_content_bytes`. If she leaves `traces` out, every setting takes its default, and `traces.enabled`, which controls whether the destination receives traces, defaults to true on create. She sets it to false explicitly:

```json
{
  "endpoint_url": "https://gateway.example.com",
  "workspaces": {"type": "all"},
  "traces": {"enabled": false}
}
```

`traces.enabled` cannot be null, unlike the other three settings. Her provisioning script has to send true or false, or omit the field.